Consider home-grown code that supports only ECDSA and verifies the beta Access Transparency log. Once an ML-DSA-65 key starts signing, that code meets checkpoints with multiple signature lines, which it has to accept. It also meets a `log_keys` entry of a type it cannot use, which it has to pass over by reading `algorithm` before attempting to parse `verifier_key`. Every custom verifier, meaning one used in place of `axt-verify`, needs both behaviors in place before February 5, 2027.